`unauthorized_client` returned for an authorization code, in signing in with Claude (beta), calls for one of two responses. If the person approved a request containing `offline_access` and **Offline access** was turned off afterward, turn the setting back on and repeat the exchange with the same code before it expires, since this refusal doesn't use the code up. If the cause is anything else, contact your Anthropic account team.